**Q: Can one agent hand pieces of a big job to other agents in Claude Managed Agents?**

It can, through a feature Anthropic calls multi-agent coordination. In Claude Managed Agents, this lets agents spin up other agents and direct them, so that complex work is parallelized across several agents. Availability was limited at launch: Anthropic's April 8, 2026 announcement listed multi-agent coordination as available in research preview, and developers had to request access to it. Managed Agents as a whole launched that day in public beta on the Claude Platform.